# Troubleshooting: missing or unexpected data in Compliance API chat exports

These entries cover the Compliance API's claude.ai chat and file endpoints, which are available only to Claude Enterprise organizations.

**A chat shows `"tags": {}` although a user tagged it.** Check three conditions. A chat inside a project returns an empty object: the field never carries project tags, and the chat's own tags return once it moves out. A deleted chat, recognizable by a populated `deleted_at`, also returns `{}`. So does a chat whose organization isn't eligible for tags. The empty object is also the normal value for an untagged chat, since the field is never `null`.

**List chats fails with a 503.** One possible cause is that the API couldn't read a chat's tags. A single chat with unreadable tags makes the entire page of List chats results fail. Retry the request with backoff. The same error and remedy apply to Get chat messages.

**A file that a script wrote isn't listed on any message.** When a chat continues in a session in the cloud, files that Claude doesn't give the user stay in that session. Intermediate script output is an example. Such files appear in neither `files` nor `generated_files`, and no endpoint can download them.

**A downloaded Word file turns out to be text.** The file content endpoint serves what claude.ai stored. Some documents attached to chats, for example Word files, PowerPoint files and some PDFs, are stored as extracted text and are returned that way under the original file name. The original document can't be fetched through the Compliance API. Images can differ from the upload too, because a processed copy may be served.